# Design note: an append-only tool registry for long Claude API conversations

**Goal.** Our agent's available tools change during a conversation, and we want its earlier reasoning to remain usable. On models with preserved thinking, a replayed `thinking` block verifies only while the conversation before it is unchanged.

**Decision.** We adopt the beta `inline-tools-2026-09-15`. The registry snapshots `tools` at the first request and sends that same array every time. Any change afterward becomes a single `role: "system"` message added to the history. No earlier content shifts, so thinking produced before the change continues to verify.

**Two groups of tools.** Tools that we know about at the start, but want to show later, go into the snapshot with `defer_loading: true` and are shown by reference when needed. Tools discovered afterward are defined by value, through a `tool_addition` block that holds the full definition. Such a late tool can still be deferred by setting `defer_loading: true` within `definition`.

**Cache markers.** The message builder accepts one `cache_control` position per by-value tool, on the block or in the definition. It refuses both at once, and it refuses a marker on any deferred definition.

**Headers follow the history.** It is tempting to compute beta headers from the tools that are active right now. That would be wrong here, because a definition sent in a message persists after its tool has been replaced or withdrawn. If a tool's dated `type` needs a beta header, the registry records the header when the definition is appended and sends it on every later request of that conversation.